# Decision guide: session budget, `max_tokens`, or workspace spend limit

Three limits on the Claude Platform apply at different scopes. Choose by asking what needs to be bounded.

**The spend of one agent session.** Use a session budget on Claude Managed Agents. It is a dollar cap on a single session's list cost, and the platform meters that cost from tokens, web searches and session running time. The platform enforces it as a hard stop, and it works with any model that has a list price. A deployment gives each session it starts the same budget. Once spend reaches the cap, or goes a fraction over, the session pauses and reports `stop_reason: budget_reached`. To continue, raise the budget.

**The length of one response.** Use `max_tokens`. For agentic work, 64,000 is the recommended value. Choose 128,000, the maximum, when a single cut-off attempt is costly. Responses this large should be streamed, and your code should count `stop_reason: max_tokens` as a failure.

**The last line of defense.** Use a workspace spend limit as the final backstop behind both of the other controls.

| Control | Job | Signal when reached |
| --- | --- | --- |
| Session budget | Caps the spend of one Claude Managed Agents session | `stop_reason: budget_reached` |
| `max_tokens` | Caps the length of one response | `stop_reason: max_tokens` |

The session budget and `max_tokens` are not alternatives, since one bounds money across a session and the other bounds tokens in a response. Set each where it applies. The two stop reasons also call for different handling: the first marks a pause that a larger budget lifts, and the second marks an attempt that was cut off.